**Working out which folder `../web` means in Claude Code settings**

To know where a relative entry such as `../web` points, look at the directory in which the Claude Code session was started, because that location is the base for resolving it. From a session begun in `packages/api/`, `../web` leads to `packages/web/`. This rule governs relative paths listed in `additionalDirectories`, the setting under `permissions` that lets Claude read and edit directories outside its working directory:

```json
{"permissions": {"additionalDirectories": ["../web"]}}
```